A developer may want a Claude API application to feel faster even when the total time to finish a response hardly moves. The goal in that case is to change what the user sees while waiting. Two settings serve this purpose: streaming the response, and choosing what is displayed during the model's thinking phase. Their effect falls more on the felt length of the wait than on its real length, which is why streaming and thinking display are grouped as the levers for what the user sees while waiting.